The MCP server of Maryland Community Compass, the State of Maryland's free neighborhood development platform, exposes more than 20 read-only tools to Claude. Alongside its tools for funding, zoning, and community plans, it has a group of lookup and utility tools, which includes these ten:

```
geocode_address
lookup_parcel
lookup_environmental
lookup_historic
lookup_natural_resources
lookup_vacancy_notices
lookup_neighborhood_indicators
get_statistics
list_filter_options
get_data_sources
```